**Q: Reviewing appointments and sales pipelines with MakeBox for GoHighLevel: one skill or two?**

One. The MakeBox for GoHighLevel plugin, which connects the GoHighLevel CRM to Claude and is listed in the Claude marketplace, groups scheduling and sales in a single skill named `makebox-ghl-calendar-sales`. It reviews four things in GoHighLevel: calendars, appointments, sales opportunities and pipelines. The review takes place in an authorized location. Someone who wants to look over booked appointments and then check the opportunities in a pipeline is within this one skill's described scope. Products, invoices and payments fall under a separate skill in the same plugin, `makebox-ghl-commerce-finance`.